# How to Save a Website Login for Claude

Saved logins let Claude sign in to a website for you when it uses its browser. They are in beta and rolling out gradually on Pro, Max, and Ultra plans in the US. Saving happens in the middle of a task:

1. Ask Claude to do something that needs a sign-in.
2. When the sign-in card appears, open the form and type your details.
3. Check "Save for next time" and select "Continue."
4. Pick a permission mode: "Ask every time" or "Always allow."
5. Select "Save and sign in" or "Always allow and sign in."

If you would rather not store anything, leave the box unchecked or select "Sign in without saving."

**If you pick "Ask every time,"** you need a passkey, which you confirm with your face, fingerprint, screen lock, or phone. Claude helps you set one up the first time you save. You can use Apple Passwords, 1Password, or Google Password Manager, but a Google passkey works only in Chrome. Choose one that works on all your devices. Anthropic recommends 1Password, or Apple Passwords if you only use Apple devices.

**If you pick "Always allow,"** you prove it's you by signing in to Claude again. Claude can then sign in and act on that site without confirming first, so reserve this mode for sites where you accept that. It may still request approval in some cases, such as when you are on a new device or when your message doesn't name the site.

**Limits to expect**

- Each site can have one saved login.
- When the site rejects the password, Claude may remove the login you just saved.
- Some sites may not support saving. On those, the save option doesn't appear.